**`encrypted_code_execution_result`**

`encrypted_code_execution_result` holds the output and exit code of Python code that Claude ran with the code execution tool, with standard output in encrypted form. The beta Claude Messages API (`POST /v1/messages`) sends it in place of `code_execution_result` when that code called the web search tool.

```json
{
  "type": "encrypted_code_execution_result",
  "encrypted_stdout": "...",
  "stderr": "",
  "return_code": 0,
  "content": [{"type": "code_execution_output", "file_id": "..."}]
}
```

Its fields are `encrypted_stdout`, `stderr`, `return_code` and the `content` array.